**When `/loop` cannot schedule recurring work in Claude Desktop on 3P**

A Code session in Claude Desktop on 3P (third-party) may launch with Claude Code's in-session scheduling tools absent, leaving `/loop` unable to set up recurring work. In the same configuration, scheduled tasks do not start in either tab, and the scheduled task list in Code is hidden. Tasks saved on the device are the exception to the hiding: they remain visible until the user deletes them. All of this follows from an administrator setting `scheduledTasksEnabled` to `false`.